**How to update an older Claude Code configuration for version 2.0.8**

These steps apply to a Claude Code setup that still keeps options in `.claude.json`. Each step names the release that made it necessary or possible.

1. **Move the removed options.** Claude Code 2.0.8 removed `allowedTools`, `ignorePatterns`, `env` and `todoFeatureEnabled` from `.claude.json`, where they had been deprecated. Configure them in `settings.json`.

2. **Skip the restart.** Since 1.0.90, a change to a settings file takes effect immediately.

3. **Review Bash permission rules.** As of 1.0.123, matching supports output redirections. The rule on the first line below matches the command on the second:

```
Bash(python:*)
python script.py > output.txt
```

4. **Account for automatic approvals.** Version 1.0.117 added `sed` to the auto-allowed commands in acceptEdits mode.

5. **Run `/doctor`.** From 1.0.97 onward it validates the syntax of permission rules and suggests corrections. Model names get a similar check: `/model` has validated the names given to it since 1.0.111.

6. **Set optional preferences.** The `spinnerTipsEnabled` setting, added in 1.0.112, can disable spinner tips. To skip the login shell for BashTool, set the variable introduced in 1.0.124 to 1 or true:

```bash
export CLAUDE_BASH_NO_LOGIN=1
```

7. **Look for debug output in a file.** Release 1.0.123 migrated `--debug` logging to a file so that it is easy to tail and filter.

IDE users who reach 2.0.8 also get drag-and-drop support for files and folders in the chat.